Pre-injury average weekly earnings is the workers' compensation figure at the center of DXC Technology's clearest example of advancing AI with Claude, as told in Anthropic's DXC customer story. The figure averages 52 weeks of a worker's gross earnings, and it determines what an injured worker receives while recovering. DXC, which runs core systems for the global insurance industry, built its workers' compensation use case around this single number.